Questions such as who owes the business money, or what the profit and loss was for a given period, can be put to Claude when a company keeps its books in Taokeh and uses the Taokeh connector. Sales, cash, stock, expenses and payroll are open to the same kind of question. Taokeh, which makes accounting software for Malaysian small businesses, says in its Claude marketplace listing: "The figures come straight from the ledger."